`input_schema`, the JSON Schema describing a tool's inputs, is the standard that every entry in `input_examples` (sample inputs showing Claude how to call the tool) has to meet. The Claude API usually answers an invalid example with a 400, though not always: it may not check when the schema uses `pattern`, for example. Developers should therefore validate each example against the schema themselves. If `location` is required, this example is invalid:

```json
{"unit": "celsius"}
```